**Finding a connector's busiest or most error-prone tools**

An author who wants to know which tools on a published remote MCP server get the most calls from Claude, and which of them fail, can see a 7-day call count, an overall error rate, and a tool-result error rate for each tool at claude.ai/directory/manage. Only the 15 tools with the highest call volume are listed, and tools with under 5 calls are left out. This view is the Usage by tool table in the Claude directory developer portal. It is a beta metric, refreshed daily and up to 24 hours behind.